`owner`, `primary_owner`, `membership_admin`, `managed` and `user` are the five role values by which a Claude Enterprise organization can filter its invites in the Claude API. Names such as `developer` and `admin` belong to the list for Console and API organizations and are not among the Enterprise values. An Enterprise caller supplies its choices through `roles[]` on `GET /v1/organizations/invites` (List Invites):

```
?roles[]=owner&roles[]=membership_admin
```